**Our worker is in Go. Do I have to install `unzip` and `tar` in the sandbox image like the Node team did?**

No. Among the SDK helpers for self-hosted Claude Managed Agents sandboxes, Go and Python extract archives with their standard libraries. The `unzip` and `tar` requirement belongs to the TypeScript SDK, which looks for both on `PATH` and also needs Node.js 22+.

One dependency is shared by all three languages: `/bin/bash`, at exactly that location. The helpers do not consult `PATH` for it, so a bash binary installed somewhere else does not satisfy them even when typing `bash` works in your shell. If your sessions attach memory stores, the host must additionally be Linux or macOS with a writable `/mnt/memory`.